**Which roles does the person requesting a connector sign-up review need?**

We're on Enterprise and use custom roles heavily.

**Answer:** One Claude account has to carry two roles. In the Claude Console organization, it needs Admin. In the claude.ai organization that owns your listing, it needs a role that manages the listing, and on a Team or Enterprise plan that means Owner or Primary owner.

Your custom roles might not work for this. The claude.ai Admin role won't either: despite sharing a name with the Console role, it can't manage listings. With the right pair on a single account, that person can find the connector in the Console and request review of sign-up from your connector, a beta feature of Signing in with Claude.